**Plan: call the create-profile endpoint at the top of every Linked billing click, so a profile is always there. Any reason not to?**

Yes, you'd pile up duplicates. Every create request makes a new user profile, even when the `reference_id` matches an earlier one. A user profile is the record in your organization that stands for a customer, and Linked billing, in beta under Claude Platform OAuth, needs one for each Claude organization that will link.

Create it a single time, with a name and your own customer ID as `reference_id` inside `external_user_details`. Save the returned ID on the customer's record, and have the click handler read it from there. If the customer already has a profile, skip creation and link that one, unless it's archived.